**Q: Our root-cause analysis blamed a supplier, but Claude for Manufacturing's sourcing skill won't act on the flag. Why would it refuse?**

The `supplier-quote-request` skill blocks on a supplier-caused flag in two cases. The first is a flag that has not been approved. The skill treats a supplier-caused determination as a commercially significant claim that needs a human owner before a sourcing action starts, so an unapproved flag is reported as a finding that needs an owner and is not acted on. The second is a flag with no `part_revision`. The skill must check the drawing revision against the ERP item master, and that check cannot clear without one.